An astronomy club's observing planner aborts some jobs midway. Its TypeScript loop throws whenever a turn with a tool call ends for any reason besides `tool_use`, and the failing jobs all show the stop reason `pause_turn`.

That guard is too strict. From `@anthropic-ai/sdk` version 0.121.0, the beta tool runner (`client.beta.messages.toolRunner`) in the Claude TypeScript SDK resumes a `pause_turn` by itself. The developer confirms that the installed package is 0.121.0 or later, lets `pause_turn` through the check, and writes no resume code.

```typescript
const message = await messageStream.finalMessage();
const hasToolUse = message.content.some((b) => b.type === "tool_use");
if (hasToolUse && message.stop_reason !== "tool_use" && message.stop_reason !== "pause_turn") {
  throw new Error(`stopped on ${message.stop_reason}`);
}
```

The rest of the guard stays, because a truncated tool input can pass schema validation. The loop should still stop on `refusal` and `schema_enforcement_failed`.